Per-workspace buckets in Enterprise Frontier Safeguards (EFS, in beta) let each Claude workspace write to its own customer-owned storage. Claude Platform and Claude Platform on AWS support this arrangement, and you select each workspace's bucket in the Claude Console. For Google Cloud Storage, talk to your Anthropic account team first, because Anthropic limits the number of buckets and workspaces.